Diffs in the "Changes" section of a preserved-thinking migration report obey four rules. Each one fixes a single cause of invalidated `thinking` blocks on the Claude API model in use, such as Claude Mythos 5.2. Each shows break share, the share of conversations with a break, both before and after. Each carries one label: *applied and measured*, *proposed* or *needs an eval*. Finally, the numbers on the diffs reflect the order in which they are applied.